**HTTP 400 when removing an RBAC Group member**

An HTTP 400 response to a Claude API request that removes a User from an RBAC Group can carry either of two endpoint-specific codes, so the status alone does not tell them apart. Reading `error.details.error_code` in the body does. For the beta Remove RBAC Group Member endpoint, the two codes paired with status 400 are `rbac_group_grants_owner_access` and `rbac_group_owner_access_unconfirmed`. General HTTP errors are possible as well. The call is limited to Claude Enterprise organizations and cannot change identity-provider-provisioned groups of source type `"scim"`.